**Fast mode check fails on a network that blocks api.anthropic.com**

*Q: Our office firewall blocks direct requests to `api.anthropic.com`, and Claude Code's fast mode availability check fails because of it. Can I get past that? Would it also override our admin's settings?*

A: Set `CLAUDE_CODE_SKIP_FAST_MODE_NETWORK_ERRORS` to `1`. It's made for networks that block the check's direct request to `api.anthropic.com`, and it tells Claude Code to treat a failed availability check as meaning fast mode is available.

```bash
export CLAUDE_CODE_SKIP_FAST_MODE_NETWORK_ERRORS=1
claude
```

It won't override your admin. If the check returns a "disabled by your organization" response, Claude Code still honors it. For a proxy that intercepts the request instead of refusing it, the variable to use is `CLAUDE_CODE_SKIP_FAST_MODE_ORG_CHECK`.